For writing lessons, the English language arts reference of Anthropic's `k12-lesson-differentiation` skill tells Claude to keep the same prompt and writing purpose across the below-, at- and above-level tiers. What varies is structural support, which it lists as frames, organizers and models. The writing purpose must not be reduced, and the file's example is: "do not convert an argument to a summary for below-level students".